Priya, a build engineer, wrote a script that her company's machines run around each Claude coding job. It hands git a powerful token so that it can sync a mirror repository. She considers the token safe because only her script uses it, never Claude.

On a self-hosted Claude Code runner, her script is a lifecycle hook, and the token isn't out of a session's reach. A session can name a credential helper or a filter driver in git config, and the lifecycle hook can end up running it when the hook calls git. The self-hosted Agent Proxy (public beta) doesn't close this path.

The rule for Priya is to treat any credential that her hook gives git as one that a session can obtain. If a session shouldn't hold that token, the hook shouldn't pass it to git.